**Covering subdomains, the bare domain, or every host**

To send a Claude Tag credential to all subdomains of a domain, however deeply nested, enter `*.example.com`; the bare `example.com` isn't included by that pattern, and the asterisk works only in the leftmost position. Sending a credential to every host is impossible, so `*` by itself is refused. Open access to any host through Agent Proxy, with no credential attached, comes from Allow all hosts instead. The per-credential host list is the connect form's **Allowed websites** field.